**Step-by-step prompts on allowed private sites in Claude Desktop Cowork**

Once a person adds a private site to Allowed sites and attends a Cowork task, Claude works on that site without asking at every step. Claude Desktop introduced this on 2026-12-04 in v18.35363.2. An organization that wants the per-step prompts can give `mcpPersistentAlwaysAllowEnabled` the value `false`, at the cost of ending saved approvals in both Chat and Cowork. The change belongs to the built-in browser's managed configuration key, `builtinBrowserEnabled`.